When a Claude application on Amazon Bedrock needs to add a system message in the middle of a conversation, the route it uses matters. Sending one through the Converse API is not possible for any model. Sending one through the InvokeModel API works only if the model is neither ARN-versioned nor an older Claude Mythos model, which gives InvokeModel a narrower list than the Claude API has. These are the two Bedrock restrictions on the GA feature called mid-conversation system messages.